A technology columnist is finishing a comparison of AI assistants, and his editor has left a note in the margin: for each product, say which model is underneath. He has one blank left, next to Anthropic's agent that takes work by message and carries on while its user is away.

The product is Claude Duet, and Anthropic states that it is powered by Opus 5.5. The two names refer to different things, and the column should keep them apart. Claude Duet is the proactive agent that people message in an app, and Opus 5.5 is the model that powers it. An accurate line for his table would read that Claude Duet, a research preview available in Pro and Max plans in the US, is powered by Opus 5.5.